A game studio uses Claude Models on Google Cloud (Anthropic managed). Character dialogue comes from Messages API calls, and a Managed Agents session triages bug reports. Some triage runs end with odd results, and the engineer has been pasting events into a text file to rebuild what happened.

OpenTelemetry tracing gives her that history. On Claude Models on Google Cloud (Anthropic managed), it is available for both the Messages API and Managed Agents, on all models, so dialogue and triage can both be traced. OpenTelemetry is a vendor-neutral standard: a trace is the record of one request, and a span is one step in it.

To follow one thread of a triage session, she groups spans by `gen_ai.conversation.id`, which holds the session thread ID. Sorting those spans by start time lets her read the thread as a transcript.